Claude Design, Claude Slides, and Claude Docs are available on paid Claude plans for work that will be put in front of others. Claude Design makes on-brand visuals and mockups. Claude Slides makes presentations. Claude Docs makes living documents that a user writes with Claude and their team. With any of the three, the user can edit the result directly or tell Claude what to change, then share it by link or export it.